**What `cwd` determines in an Agent SDK session**

`cwd`, the working directory option of the Claude Agent SDK in TypeScript and Python, affects more than where the session runs. Claude Code reads that directory to settle three things. It decides which project's settings and hooks (callbacks at lifecycle points) load. It sets where the session's skills are discovered. It also determines which project a stored session belongs to. Without an explicit value, your process's working directory fills this role.